`always_ask` and `auto` are permission policies in Claude Managed Agents (beta); a permission policy decides whether the model's call to a tool runs. With self-hosted sandboxes, serve any custom tool that needs one of these two policies from a process the sandbox can't reach. Otherwise, code on the worker's host, including the agent's `bash` commands, could bypass the policy by going straight to the tool's code or credentials.